The email-signup-landing-pages skill belongs to Email List Growth - Automations.app, a plugin in the Claude marketplace. It drafts a landing page where visitors sign up by email for a newsletter, waitlist, resource, course or campaign. The draft covers four elements: the copy, the layout, a thank-you page and measurement.